**Q: Our gateway routes by region, but for MCP event subscriptions the region is buried in the arguments. Can the server expose it somehow? Anything I should avoid exposing?**

A server can surface it as a header. In the MCP Events extension proposal (SEP-3415, created 2026-10-05), a server MAY mark properties in an event type's `inputSchema` (the schema for subscription arguments) with `x-mcp-header`, the annotation that Streamable HTTP defines for tool parameters. Intermediaries can then route and apply policy on arguments such as a region or a tenant without parsing the body.

```jsonc
"region": { "type": "string", "x-mcp-header": "Region" }
```

Header values are visible to network intermediaries. For that reason servers SHOULD NOT annotate arguments that may hold sensitive data, such as a filter on a sender address.